**Three teams compared: how context shaped their scan results**

Anthropic published "Using LLMs to secure source code" on May 27, 2026, as a set of best practices for using Claude Opus to build a threat model and to discover, verify, triage and patch vulnerabilities. A repo with skills for interactive workflows and a demo harness for autonomous scanning accompanies it. In discussing threat models, which define what counts as a vulnerability for a system, the guide reports the experience of several teams.

| Team | Situation | Reported result |
|---|---|---|
| First | Noticed the model did best on systems with well-documented threat models, design docs, requirements and constraints | With a well-defined threat model, findings "were exploitable 90 percent of the time" |
| Second | Distilled hundreds of past CVE and security-fix commits into "bug-shape" hints | Three exploitable issues found in an hour |
| Third | Scanned a large project | A 40% false positive rate |

The second team asked the model two questions: was the fix complete, and was it applied everywhere else? In its words, "'What have people exploited in the past' is sometimes a much easier cheat-code towards success than 'find me vulnerabilities in this codebase.'"

The third team's result had an unusual cause. Its findings were reproducible, and the proofs of concept (PoCs) proved exploitability. The dev team that owned the code dismissed them anyway, because the bugs did not fit the project's threat model. A CISO from a different team summed up the problem by saying the model has "good context of the code, but not good context of us."